**The load-bearing claim of claude-for-msft-365-install**

The `verify` skill of Anthropic's claude-for-msft-365-install plugin names one claim as load-bearing: clearing a manifest never touches the user's chat history. On macOS, each Office app has a container at `~/Library/Containers/com.microsoft.<app>`. Inside it, manifests live in `Data/Documents/wef`, while storage lives in `Data/Library/WebKit/WebsiteData`. These are different subtrees, so removing a manifest from the first should leave the second unchanged.